Which call sends a file to the Claude API from Java, and which imports does it need? With the Anthropic Java SDK, you describe the file in a parameters object, pass it to the upload method and receive a metadata object in return. The two types involved come from one package, `com.anthropic.models.files`: the parameters are a `FileUploadParams`, and the result is a `FileMetadata`. The method itself is `upload`, reached through `files()` on the client.

```java
import com.anthropic.models.files.FileMetadata;
import com.anthropic.models.files.FileUploadParams;

static FileMetadata send(AnthropicClient client, FileUploadParams params) {
    return client.files().upload(params);
}
```